On match weekends, a sports statistics site runs one coordinating agent that hands each league to a helper agent, and it also exchanges updates with a separate agent that writes headlines. The developer has added hand-written code to nudge helpers that the coordinator seems to forget about.

Claude Fable 5 is a strong candidate for the coordinator role. Delegation and collaboration are among its improvements over Claude Opus 4.8: it is significantly more dependable at dispatching parallel subagents (the per-league helpers) and at sustaining them. It also reliably manages ongoing communication, both with long-running subagents and with peer agents such as the headline writer.

After moving the coordinator to Claude Fable 5, the developer can re-evaluate whether the nudging code is still needed, as part of a wider review of existing instructions, tools, and guardrails.